Profiling a Java service that streams Claude's answers to call-center agents, a performance engineer sees noticeable time spent turning incoming events and date strings into objects. She is considering writing her own parser.

An upgrade is worth trying first. Version 3.17.0 of the Anthropic Java SDK, released on 2026-12-03, made three performance improvements in the client: it parsed timestamps without throwing exceptions first, sped up the decoding of streamed events and other unions (types that hold one of several variants), and sped up the decoding of unions with many variants. A service on an earlier version gets these by moving to 3.17.0 or later.

The release also had two API additions: the beta analytics list of projects in the new projects experience, and the `organization_url_fetch_disabled` error code.